Whether a proposed trademark is confusingly similar to another is left for an attorney to decide, so a triage should flag uncertain points and never arrive at "not confusingly similar." Under that rule, Claude is told to go factor by factor through the applicable circuit's likelihood-of-confusion test (du Pont, Polaroid, Sleekcraft or other), raising a flag on each without concluding. The rule comes from the `clearance` skill in the `ip-legal` plugin of Anthropic's anthropics/claude-for-legal repository.